# Margin notes on a short Ruby script that shows Claude a file

The script below uses the Anthropic Ruby SDK to upload a PDF to the Claude Files API and then ask a question about it through the Messages API. The variable `client` is an SDK client created beforehand. Numbered comments match the notes.

```ruby
require "pathname" # (1)

file = client.files.upload( # (2)
  file: Anthropic::FilePart.new(Pathname("handbook.pdf"), content_type: "application/pdf")
)

message = client.messages.create(
  model: :"claude-opus-5-6",
  max_tokens: 16000,
  messages: [{
    role: "user",
    content: [ # (3)
      { type: "document", source: { type: "file", file_id: file.id } }, # (4)
      { type: "text", text: "Summarize this document." }
    ]
  }]
)
```

**(1)** The upload names a file on disk with `Pathname`, so the standard library that provides it is loaded first.

**(2)** No beta header appears here or anywhere else in the script. The Files API is out of beta and lives at `client.files`. The condition is the SDK version: 1.64.0 or later. A project that still sends `files-api-2025-04-14` is running older code that can be moved off that header.

**(3)** One user message carries both parts of the request. Its `content` is an array of content blocks, the typed pieces that make up a message. The first block points to the file and the second holds the instruction.

**(4)** The word `type` occurs twice on this line, with separate jobs. The inner one, `"file"`, says that the source is an uploaded file. The outer one, `"document"`, says what kind of block this is. Had the upload been an image, the outer value would be `"image"` and the rest of the line would stay as written.